**Online Archive mailbox and Claude's email search**

The Online Archive mailbox, also called the In-Place Archive, is a separate mailbox that Claude's Microsoft 365 connector doesn't search. Messages that a retention policy has moved into it don't appear in Claude's results. It is different from the Archive folder inside a user's primary mailbox, which the connector does cover, along with the rest of the primary mailbox and any shared mailboxes that the user can access.